A CA, short for certificate authority, is the signer of the server certificate in a Claude Enterprise MCP tunnel, and the server certificate in turn identifies your proxy to Anthropic. When the tunnel stack's setup component creates the CA, it is valid for 5 years. You replace it yourself, and the replacement needs a new setup token, which an Owner (Owner or Primary Owner) creates in claude.ai.